**Q: How do I get Knock hooked up to my coding agent, and will the Knock plugin for Claude tell me how my app should fire the notifications?**

Use knock-setup, a skill in the Knock plugin on the Claude plugin marketplace. It does three things. First, it connects Knock to your coding agent. Second, it discovers and builds notification workflows. Third, it recommends how to trigger those workflows from your application, which answers the second half of your question. The plugin's description words the triggering step as a recommendation: "recommend how to trigger them from your application."